Marcus got started as an agent last month and is trying out TurboOffice. He has no question about any particular house. He wants to know what his trial costs, whether he or someone else pays, and which setup steps he hasn't finished.

These questions belong to the account skill in the Turbooffice plugin for Claude, because that skill covers the user's own TurboOffice account rather than a deal. Its scope includes the plan, the trial and what it costs, who pays for it, and what is limited. It also covers the setup still open, such as association forms (GAR is one example), a license or the AI assistant. With the plugin added to Claude, Marcus can ask about his trial and his unfinished setup there.